Staff at a nonprofit use an internal tool that drafts grant proposals with Claude. Short sections always arrive. Full proposals sometimes end in a failure or a timeout from one branch office, with nothing received from Anthropic. The tool sends one request through the Anthropic TypeScript SDK and waits silently for the whole reply.

The waiting is the weak point. For a non-streaming request, the Claude API sends the response headers only when the response is complete. Some networks might drop idle connections after a period of time, and the request can then fail or time out without a response.

The streaming Messages API fits longer-running requests like these, and a large `max_tokens` value should be avoided without it. In TypeScript, the developer calls `client.messages.stream()` and then `finalMessage()` to collect the finished proposal, or passes `stream: true` to read the events directly.